**Choosing a Claude API version for a Messages request**

The Claude API is versioned, and a developer creating a message may want to say which version a call uses. That choice is made in an HTTP header, not in the JSON body. On `POST /v1/messages`, the Messages API endpoint that generates the next message in a conversation, the optional string header that selects the API version is named `anthropic-version`.